On his first morning with a new security plugin, a mobile app developer has finished the installation in Claude Code and needs to connect it to his Aikido account. He does not know where the credential comes from or how to enter it.

For the Aikido Security plugin for Claude Code, configuration follows installation and uses an Aikido API key. He gets the key at app.aikido.dev by opening Settings, then Integrations, then IDE Plugins (Settings → Integrations → IDE Plugins). Back in Claude Code, he runs the setup command followed by the key:

```
/aikido:setup your-api-key
```

He replaces `your-api-key` with the key he obtained. The plugin requires an Aikido API key, so this step comes before scanning. Once it is done, `/aikido:scan` is the command he uses to check modified or new files.